A Claude Enterprise member reopens a conversation and finds it running on their default model instead of the one they had been using. Another sends a message, gets an error saying the model isn't available, and is asked to switch. The first results from an administrator having disabled the model, and the second from sending at the moment of that change. A third member's next message runs at a lower effort level than selected, because the model's effort cap was reduced beneath it. All three follow from edits to model access settings.